**Microsoft Entra token versions in Claude API Workload Identity Federation**

Microsoft Entra ID issues access tokens in two versions, and an Azure workload that federates to the Claude API needs its Anthropic configuration to fit the version it receives. The version depends on the app registration that represents the Claude API audience. Setting `api.requestedAccessTokenVersion: 2` on that registration produces v2.0 tokens. Reusing an existing registration in which `requestedAccessTokenVersion` is unset produces v1.0 tokens. To find out which case applies, decode a sample token and read its `ver` claim.

Four things vary with the version:

| Item | v2.0 | v1.0 |
|---|---|---|
| `iss` claim | `https://login.microsoftonline.com/<TENANT_ID>/v2.0` | `https://sts.windows.net/<TENANT_ID>/` |
| **Token issuer** selector in the Claude Console's **Connect workload** wizard | **v2.0 (login.microsoftonline.com)** | **v1 (sts.windows.net)** |
| `aud` claim | Client ID of the audience app registration | Identifier URI passed as `resource`, such as `api://<APP_ID>` |
| Claim holding the caller's client ID | `azp` | `appid` |

The federation issuer is the Anthropic record for the tenant's token issuer, and its `issuer_url` has to reproduce `iss` exactly. Both URLs share one JWKS (the set of signing keys), which means discovery mode works for both versions. The federation rule, which states what a token must contain, needs an `audience` equal to the decoded `aud`. An exact audience makes the rule reject tokens that were issued for other applications.

The `oid`, `sub`, and `tid` claims hold identical values in v1.0 and v2.0 tokens. A rule's matches on the managed identity's object ID and on the tenant ID therefore need no change between versions, and the rest of the setup applies as is.